**oc-status (litigation-legal plugin)**

The oc-status skill belongs to the litigation-legal plugin in Anthropic's GitHub repository anthropics/claude-for-legal, a plugin built for in-house litigation counsel who manage many matters at once. "OC" stands for outside counsel, the external firms running those matters. The skill generates weekly status-request email drafts addressed to outside counsel across the active portfolio of matters. Its output is one markdown draft for each matter, and it adds Gmail drafts when the Gmail MCP, a separately configured server integration, is available.